`url` in a download event is supplied by the remote server, not by your application. In the Claude API's browser use tool (`browser_toolset_20260801`), it is rendered into text Claude reads, and after redirects it frequently includes signed credentials in its query string. Remove the query parameters that shouldn't be in Claude's context. Sanitize the value before you report it in `state_changes`, and likewise before you build a filesystem path from it.